**Can I block connectors by API from my Claude Console organization?**

*I figured anything under `/v1/organizations` works for every org type. We build on Claude Platform and I wanted to call Set Connector Request Block.*

It isn't available there. The Connectors API, which includes the Set Connector Request Block endpoint (`POST /v1/organizations/connector_request_blocks/{directory_connector_id}`) for stopping members from asking for a directory connector, is in beta and is available to Claude Enterprise organizations only. Two kinds of organization are excluded by name: Claude Platform (Claude Console) organizations, and organizations with HIPAA readiness enabled. An eligible Claude Enterprise organization calls the endpoint with an Admin API key that has the `write:connector_requests` scope, plus the header `anthropic-beta: ce-connectors-2026-09-16`.